**Reading events newest first to verify an interrupt**

Was the interrupt enough? To find out on a self-hosted Claude Managed Agents server, give the session a few seconds, fetch its status, and look at its most recent events by setting `order` to `desc` (C# and Go call it `Order`). Two outcomes end the checking, and both require `idle`. In one, the latest `session.status_idle` event reports a `stop_reason.type` of `budget_reached`. In the other, nothing of type `session.thread_status_running` has appeared since the last interrupt. Any other result means interrupting and looking again.